A 503 Service Unavailable response from the Compliance API's messages endpoint for a local session, while session metadata still shows up in listings, matches a specific situation. It is what an organization with customer-managed encryption keys sees for as long as its key cannot be used. Transcript content is unavailable in that state, but metadata is not. When the key is usable, such an organization retrieves local session transcripts, such as those of Cowork and Claude Code on users' machines, in the ordinary way.